Features that have not yet joined the standard Claude API are accessed through beta headers. Running Claude Managed Agents sessions with tool execution in your own infrastructure is such a feature: self-hosted sandboxes hold beta status on all models. To use them, the one beta header value listed as required is `managed-agents-2026-04-01`.